In financial services, managing sensitive client and stakeholder workflows can involve controlling access to shared materials and monitoring engagement. A Dropbox DocSend user can carry out those tasks from Claude, and can also get quick answers to questions about their own DocSend data, by adding the DocSend connector from the Claude marketplace.